**Am I right that the Klue connector lets Claude manage battlecards too, including removing them, and not just pull them up?**

Yes. The Klue connector listed in the Claude marketplace has four battlecard tools, one each to extract, create, update and delete battlecards:

```
klue-cards_extract_battlecards
klue-cards_create_battlecard
klue-cards_update_battlecard
klue-cards_delete_battlecards
```

All four sit under the `klue-cards_` prefix, the same prefix that the connector's card tools use, such as `klue-cards_create_card`. The extract and delete names end in the plural `battlecards`, and the create and update names end in the singular `battlecard`.